As a Beta Service, Claude Platform OAuth is prerelease software. Anthropic provides it under the Service Specific Terms (https://www.anthropic.com/legal/service-specific-terms) along with the developer's own agreement with Anthropic, for example the Commercial Terms of Service (https://www.anthropic.com/legal/commercial-terms). While the beta lasts, endpoints can change, parameters can change, and so can behavior. Anthropic also warns that the service might not be suitable for production use, which matters to anyone shipping the Claude sign-in button or the Linked billing button.